The first block of a Claude response is not the answer when thinking took place, since reasoning blocks sit ahead of the text block, and there may be several. PHP code that wants each kind has to walk through `$message->content` and identify every block before reading it. The Anthropic PHP SDK allows a string comparison, shown here, or `$block instanceof ThinkingBlock` with the class `Anthropic\Messages\ThinkingBlock`, the form that lets PHPStan narrow the type.

```php
foreach ($message->content as $block) {
    if ($block->type === 'thinking') {
        echo $block->thinking;
    } elseif ($block->type === 'text') {
        echo $block->text;
    }
}
```